**Q: I'm new to posting regularly and always plan more than I finish. What would Saypage's calendar skill in Claude put into a weekly plan?**

The `content-calendar` skill in the Saypage plugin plans your Instagram week, and the first item in its Claude marketplace description is how many posts you can really make. The plan then sets the format and the subject of each post. It also covers the call to action, meaning what the post asks people to do, and the Saypage page or automation that sits behind that call to action. Daily stories are part of the weekly plan as well.